**Can I count on my Claude chat history sticking around if I only use Word in the browser? I figured it would be safer than on desktop.**

No, treat it as temporary. Claude for M365 keeps chat history in browser storage on your device, and Anthropic does not back it up. In Office on the web the add-in runs in a cross-origin frame, meaning it is embedded from a different address than the page around it, so browsers classify its storage as third-party.

Tracking prevention, policies that block third-party cookies, and similar controls partition or evict that storage. Browsers also evict third-party storage on their own schedule, so conversations from Word on the web can disappear without you deleting anything.